A real-estate platform builds a quarterly chart of how many sessions its developers ran locally. The listing job hit a 503 about `retention overrides`, so the developer saved the position and intends to pick up from it in three days.

Resuming risks an undercount. On the Compliance API local session list endpoint (sessions run on users' machines), a `page` token older than 24 hours is still accepted, but it is re-evaluated against the current retention boundary, so a parked walk can skip sessions. There are two ways to handle `The local-sessions index cannot currently evaluate retention overrides for this page. Try again later.`:

- Retry later, restarting the listing without the `page` parameter.
- Narrow the `created_at` window until the request succeeds, then export the skipped range separately on a later run.

The second option lets most of the quarter load now, provided that the job records the missing range.